**Q: I'm looking through the self-hosted sandbox examples in anthropics/claude-quickstarts. Do the Cloudflare, Daytona, Modal and Vercel folders each have their own agent?**

No, they share one. The file `managed-agents/self-hosted-sandboxes/webhook-demo/agents/webhook-demo.md` in the anthropics/claude-quickstarts repository defines a single demo agent for all of the webhook-started providers: `cloudflare-containers/`, `cloudflare-worker/`, `daytona/`, `modal/` and `vercel/`. Those five providers also run against the same self-hosted environment, declared once in `environments/webhook-demo.yaml` inside the `webhook-demo` directory. That environment is a work queue, and whichever provider you deploy drains it. Each provider's own README explains where the environment's `env_...` ID goes and how to start a test session.